**MCP Inspector CLI client (`--cli`)**

The CLI client of the MCP Inspector, the testing tool for Model Context Protocol servers, is selected with `--cli`. A run has four steps: it connects to a server, invokes the single request named by `--method`, prints the result, and exits. Because every invocation is self-contained, it suits CI pipelines, shell one-liners, and coding agents that need to verify a server change immediately.

```bash
npx @modelcontextprotocol/inspector --cli node build/index.js --method tools/list
```